The earnings-analysis skill in anthropics/financial-services lists four components for an XLS model when one is created alongside an earnings update. They are a quarterly model tab, updated annual projections, a revised DCF (discounted cash flow valuation), and an updated comps analysis (a comparison against comparable companies). The list appears in Step 14 of the workflow, which treats the spreadsheet as optional for earnings updates because the DOCX report is the primary deliverable.